# Decision guide: choosing a reading tool in the Claude Messages API browser toolset

Three of the browser tools in the Claude Messages API return information about a tab in different forms. The right choice depends on what the result will be used for.

**Will a later action need to target an element?** Choose `read_page`. It returns a structured accessibility tree of the page, and the tree includes element references written like [ref_7] that later actions can use as targets. Passing `ref` limits the tree to the subtree rooted at that element. The output stops at a cap of 50,000 characters, and when a page exceeds it the remedy is to narrow the read with `ref` or a smaller `depth`.

**Is the goal the words on the page?** Choose `get_page_text`. Its result is the page's visible text as plain text, with article content given priority. It suits articles, documentation and other text-heavy pages.

**Is the question about logs, errors or warnings?** Choose `read_console`. It returns console output, one line per entry, that has accumulated since the driver attached to the tab and since the last read. An empty result calls for care: for a tab that existed before the driver attached, emptiness does not mean there was no traffic.

**Which tab gets read?** All three tools have an optional `tab_id`. For `read_page` and `get_page_text`, as for `scroll` and `scroll_to`, the field names the tab to act on, and omitting it means the active tab is used. A `get_page_text` input aimed at a specific tab (the identifier is illustrative) looks like this:

```json
{ "tab_id": "tab_a" }
```